**The decision table in `resources-and-prompts.md`**

The `resources-and-prompts.md` reference of the `build-mcp-server` skill, in the `mcp-server-dev` plugin, ends with a quick decision table that matches five goals to Model Context Protocol (MCP) features. A tool lets Claude fetch something on demand, with parameters. A resource exposes browsable context such as files, docs and schemas. A resource template exposes a dynamic family of things, such as `db://{table}`. A prompt gives users a one-click workflow. Elicitation asks the user something mid-tool and is covered in `elicitation.md`.